**Worked example: pricing two turns with thinking on Claude Opus 5.5**

Claude Opus 5.5 costs $4 per million input tokens and $20 per million output tokens, in USD. Take a Claude API request with a 2,000-token prompt. The model reasons for 3,000 tokens before answering, which is the thinking feature at work, and then writes a 500-token answer.

| Part | Tokens | Rate that applies | Cost in USD |
| --- | --- | --- | --- |
| Prompt | 2,000 | Input | $0.008 |
| Thinking | 3,000 | Output | $0.06 |
| Answer | 500 | Output | $0.01 |

The three rows add up to $0.078, and thinking accounts for the biggest share. Its row uses the output rate because thinking has no price of its own: thinking tokens are output tokens, visible or not. No row exists for a thinking summary, since producing one isn't charged.

**The second turn.** When the user replies, the 3,000 thinking tokens return as input, together with the prompt and the answer. That is 5,500 tokens of history. At $4 per million they cost $0.022, of which $0.012 is the earlier thinking. A retained thinking block counts at the length of the full reasoning, so a brief summary doesn't shrink the 3,000. Whether earlier blocks are retained varies by model, and a block that the API strips or drops is not billed.

**With prompt caching.** Caching the conversation changes the price of that history. Earlier turns, including their thinking, are then billed at the cache read rate, which differs from model to model. The thinking settings have to be identical from one request to the next for the cache to keep matching.